**List Plugin Marketplaces (Claude API, beta)**

List Plugin Marketplaces is a beta organization endpoint of the Claude API. It lists the plugin marketplaces that Plugins live in, newest first. The list includes two kinds: the organization's own plugin marketplaces and the personal ones that belong to its members. The request is a `GET` to `/v1/organizations/plugin_marketplaces`.

```http
GET /v1/organizations/plugin_marketplaces
```